**Q: Matter workspaces and ip-legal's cease-desist skill: how do they interact?**

Anthropic's ip-legal plugin (from the claude-for-legal repository) has a `## Matter workspaces` setting, and the cease-desist skill tells Claude to check it before choosing a mode. When `Enabled` is marked `✗`, Claude skips the matter step and works from practice-level context. With workspaces turned on but no matter active, Claude asks which matter the work is for. You can answer in one of two ways: say `practice-level`, or switch to a specific matter by its slug:

```
/ip-legal:matter-workspace switch <slug>
```